**Q: I thought keys for the Compliance API never expire, yet our nightly Activity Feed pull just died with an expiry error. How?**

That belief holds for only one of the two key types. Compliance Access Keys (`sk-ant-api01-...`) are not created with an expiration date. Console Admin API keys (`sk-ant-admin01-...`) can have one, and after it passes, the Compliance API returns a 401 `authentication_error`:

```text
API key has expired.
```

So your job is using a Console Admin API key. The fix is to create a new key and update the job to send it. If the replacement is another Console Admin API key, create it while the Compliance API is enabled, so that it carries `read:compliance_activities` for `GET /v1/compliance/activities`.